**Q: MacBook user. A coworker on Windows told me to set the Reading Pane to "Bottom" and look on the Home tab for Claude. How does it go on a Mac?**

Those directions are for classic Outlook on Windows. In Outlook on Mac, open the View menu and set the Reading Pane to Right or Below. Claude for Outlook depends on this setting because Microsoft states that add-ins are unavailable otherwise.

Then select a message and select Claude on the toolbar. If the button isn't showing, select the ellipsis button on the toolbar and choose Claude from there. Claude for Outlook on Mac also needs a Microsoft 365 subscription and macOS 13.3 or later. On earlier macOS versions, use Outlook on the web in a current browser.